**I waited, tried my claude.ai import again, and Claude Desktop still tells me "The import can't start until a one-time download finishes". Is there anything else I can do?**

At this point the problem goes to your administrator. In Claude Desktop on third-party (3P), the message means that the computer lacks a version of the Claude CLI binary (the helper program that runs imports and conversations) able to import a claude.ai export, and that the download isn't finished. When it returns after a retry, make two requests of your administrator. Ask them to work through the troubleshooting titled "Workspace or Claude CLI fails to download", and ask them not to remove any earlier version of the binary that is on the computer.